Versioning of agents in Claude Managed Agents serves three ends. For reproducibility, a session (a stateful interaction with an agent) can be tied to a known-good configuration. For safe iteration, updating the agent does not break sessions already running on the old version. For rollback, new sessions can point at the prior version while a regressing system prompt is debugged. A pin looks like this in the Python SDK:

```python
session = client.beta.sessions.create(
    agent={"type": "agent", "id": agent.id, "version": 3},
    environment_id=environment_id,
)
```